**Q: I bounce between too many windows all day. Am I right that with the Fax.Plus plugin I could fax a file, see whether it arrived and read incoming faxes, all while staying in Claude?**

Yes, you have it right. The Fax.Plus plugin, a cloud-based fax service in the Claude marketplace, describes exactly those three activities: sending faxes with attachments, checking delivery status and viewing received faxes. All three happen through natural conversation, so you ask Claude in ordinary language. You might ask it to fax an attached document, later ask whether that fax was delivered, and then ask to see what has come in. The Fax.Plus listing says you can manage fax communications "directly from Claude without switching apps."